With a launch calendar open beside a list of AI policy gaps, a product counsel at a travel booking site has to tell the team what must be decided now and what can wait.

The "Next steps" checklist in the sweep report of the policy-monitor skill, part of the ai-governance-legal plugin in the GitHub repository anthropics/claude-for-legal, sets the timing:

```markdown
- [ ] Review REQUIRED updates — decisions needed before the associated use cases
  go live (or immediately if already live)
- [ ] Review ADVISABLE updates — lower urgency, address at next policy refresh
- [ ] Add new use cases to registry (if any flagged above)
- [ ] Next scheduled sweep: [date]
```

The difference follows from the definitions. Leaving a REQUIRED gap open creates a material misrepresentation, so it needs a decision before go-live, or immediately for a use case already live. An ADVISABLE gap involves a practice that is defensible without updating, so it can be addressed at the next policy refresh.